Only Claude Enterprise organizations can call the API that lets scripts and Terraform configure Claude Tag, and that API is still a beta, identified by the beta header `experimental-claude-tag-2026-10-21`. Its name is the Claude Tag API. Documented as part of it is an organization setting that stops most manual changes in claude.ai and Slack so the automation's values hold, which is Claude Tag read-only mode.